A slash command such as `/skill-name` lets a user start a skill in Claude Code or Cowork by typing it. In an organization that uses customer-managed encryption keys, the Claude Enterprise Analytics API does not count skill use that begins this way. The omission shows up in skill usage and in the Cowork skill counts within user activity. When Claude invokes a skill without a slash command, that use is counted as usual.